**How to prepare for a setup repair on a Claude Enterprise MCP tunnel**

Setup repairs for an MCP tunnel in Claude Enterprise include two actions: running setup again, and revoking a certificate authority (CA) that isn't being used. The CA is the credential that signs the server certificate, which identifies your proxy to Anthropic. These steps assume that the tunnel stack's setup component creates the certificates. With your own certificates, no setup token is needed and the upkeep differs.

1. Decide whether the problem belongs to setup at all. Proxy settings and chart values are part of the tunnel's configuration, which is a separate topic from setup repairs.
2. Count the tunnel's CAs before a second setup run. The maximum is 2, and an expired CA still counts until it's revoked. Setup can fail at that limit.
3. If one of those CAs is unused, plan to revoke it. A revoked CA no longer counts toward the maximum.
4. For CA work done by the setup component, ask an Owner or Primary Owner for a setup token from claude.ai. The token works for one tunnel, lasts 1 or 7 days, and lets the setup component add, view and revoke that tunnel's CAs.
5. Check any code of your own that calls Anthropic's tunnel certificate API, which is in beta. A call made with a setup token must send this header:

```
anthropic-beta: mcp-tunnels-2026-06-22
```

6. Have an Owner revoke the setup token after setup. A running install doesn't need it, and an unrevoked token counts toward the tunnel's maximum of 20 setup tokens even after it expires.